**Secrets manager copy of the old MCP tunnel connect token**

Your secrets manager is the fallback during a Docker Compose connect token switch for a Claude Enterprise MCP tunnel. Confirm that it holds the old token before you start, since the switch overwrites `data/connect-token`, and leave the copy there until the token is revoked. If the switch fails and you can't correct the cause immediately, rerun the **Store the new token** command from the deployment directory and enter the old token:

```bash
(
  sudo -v && printf 'Connect token: ' && read -rs TOKEN; echo
  [ -n "$TOKEN" ] && printf %s "$TOKEN" |
    sudo install -m 0400 -o 65532 -g 65532 /dev/stdin data/connect-token &&
    sudo ls -l data/connect-token
)
```